Ilya is a backend developer building an order-support tool that calls the Claude API. His company's administrator recently turned on a toggle in Claude Enterprise that keeps processing in the United States, and Ilya is about to mark the location question for his integration as settled.

He has one more place to look. The toggle is US-only inference, a setting on usage-based Enterprise plans that keeps inference (the model processing behind Claude's responses) on US servers. It applies to the Claude Enterprise organization, covering usage across the Claude apps such as Claude Code and Claude Desktop. Inference location options for the Claude API are treated separately, under the topic of data residency in the Claude API Docs. Ilya should read that material to decide how location is handled for his API requests.